Overnight developments, earnings reactions and trade ideas across the coverage universe are the three subjects of a concise morning note that Claude can be told to draft with Anthropic's anthropics/financial-services repository. The repository's README warns that such a note is a draft for a qualified professional to review and is not an investment recommendation, and it says nothing in the repository constitutes investment advice. The instruction comes from the equity-research plugin's `morning-note` command, which first has Claude load the `morning-note` skill:

```
Load the `morning-note` skill and draft a concise morning note covering overnight developments, earnings reactions, and trade ideas across the coverage universe.
```